**Timeline: a rewrite inherits the name `acme/api`**

This sequence follows one Bundle through the Claude Tag API (beta, Claude Enterprise organizations only). The Bundle's write access list holds `acme/api`.

**Monday.** Engineers rename the old service to `acme/api-v1` and give a new repository the name `acme/api`. The Bundle's *stored name*, the name as of the last change to the list that holds the repository, is still `acme/api`.

**Tuesday morning.** A script sends its saved list, `["acme/api"]`, to Update Bundle Repositories. The API returns `repository_renamed`, with `acme/api` mapped to `acme/api-v1`. A refused entry means that nothing is stored.

**Tuesday noon.** The script sends `["acme/api-v1"]`. This changes nothing, and a request that changes nothing doesn't refresh stored names.

**Wednesday.** The team wants Claude on the rewrite only, which takes two requests:

```json
{"repositories": ["acme/api", "acme/api-v1"]}
```

```json
{"repositories": ["acme/api"]}
```

The first grants both repositories. In it, `acme/api` is an *added entry*, since a current read doesn't return it in that list. It must be in a connected GitHub organization, and the GitHub App must reach it. Because the list changed, the Bundle now stores the new name, and the second request leaves only the newcomer.

**The risk afterward.** The API generally refuses former names from an outdated saved list, but it can accept one that something else has taken. That acceptance can grant access to a different repository. An old copy containing `acme/api` now points at the rewrite.

Stored names also stay as they are after a removal-only request if the organization stores data outside the US, or if it uses, might use, or couldn't be checked for a customer-managed encryption key (CMEK).